**Should every request go to the model that costs a fortieth as much?**

No. A price forty times below `claude-opus-5-6` and twenty times below `claude-sonnet-5-6` is tempting, but on the Claude API most tasks should still default to Opus, and high-volume production workloads are pointed at Sonnet. The low-priced model is meant only for work that is simple and where speed is critical. That model is `claude-haiku-5-5`, billed at $0.10 for 1M tokens of input and $0.50 for 1M tokens of output.